Writing your own self-hosted sandbox worker for Claude Managed Agents (beta) brings a per-call duty that the SDK worker handles in some SDK versions. Whenever the agent calls a custom tool, meaning a tool implemented in your code, your worker should take account of what was decided about permission for that call and act on it. This is called acting on the call's permission outcome.